A tear sheet generated with the S&P Global plugin needs a header banner, titled headings, tables, bulleted lists and a footer, and its tear-sheet skill supplies one function for each. The banner comes from `createHeaderBanner(companyName, leftFields, rightFields)`, headings from `createSectionHeader(text)`, tables from `createTable(headers, rows, options)`, bullets from `createBulletList(items, style)` and the footer from `createFooter(date)`. That makes five component functions in total, built on the `docx` library for Node:

```javascript
const docx = require("docx");
```